Mid-conversation system messages have reached general availability on all five platforms: the Claude API, Claude Platform on AWS, Amazon Bedrock, Google Cloud Vertex AI and Microsoft Foundry. Bedrock carries two exceptions that depend on the API being called. Its Converse API takes no such messages on any model. Its InvokeModel API takes them on fewer models, leaving out ARN-versioned models and older Mythos models.